Analysts who want Claude to carry out financial analysis with sources attached, or to build financial models of public companies, can find a plugin for that purpose in the Claude marketplace. It works by linking the user's own Kepler account to Claude, and its marketplace page offers an "Add to Claude" link. The plugin is listed under the name Kepler.